The Anthropic SDKs page automatically through the Workload Identity Federation (WIF) lists of service accounts, federation issuers and federation rules, fetching more pages on demand during iteration. Python uses `for`, TypeScript `for await`, C# `Paginate()`, Go `ListAutoPaging()`, Java `autoPager()`, PHP `pagingEachItem()`, Ruby `auto_paging_each`, and Rust `auto_pager()`. The `ant` CLI fetches further pages as well. In Python:

```python
client = anthropic.Anthropic()

for issuer in client.organization.federation.issuers.list(limit=20):
    print(f"{issuer.id}: {issuer.name}")
```